An IT administrator at a logistics firm is testing a supplier's Claude connector. The supplier told him that a sign-in card would appear when staff ask for account data, yet the data arrives and nobody is asked to log in. He suspects that the supplier's server is skipping its check.

The server may be working correctly. It uses lazy authentication, where an MCP server allows public tools at once and refuses calls to protected tools that carry no valid token. Ordinarily that refusal puts an inline **Connect** card in the conversation. If the user's organization has Enterprise Managed Auth configured for that connector, the same refusal triggers a silent token exchange instead. Claude retries the tool call automatically, and the user sees no prompt. The administrator should check whether his organization has Enterprise Managed Auth configured for this connector, since that explains the missing card.